**Q: My Blueprint nodes for the Zoom Meeting SDK don't line up with each other anymore. I'm thinking the common validation checks belong in a small C++ layer. Is that the recommended approach?**

Yes. The partner-built Zoom plugin in anthropics/knowledge-work-plugins recommends this in its Unreal Meeting SDK join/start pattern. The wording, from its Blueprint/C++ guardrails, is: "Keep a thin C++ adapter for shared validation logic when Blueprint nodes diverge." The recommendation is conditional, since it applies when Blueprint nodes diverge. The adapter is also meant to stay thin, and its stated job is to hold the validation logic that is shared.